# Skills over MCP in Claude Code

MCP servers give Claude Code access to tools, databases, and APIs. Skills over MCP adds another thing that a server can deliver: skills, offered alongside the server's tools.

## Which servers can supply skills

Three kinds of server qualify: claude.ai connectors, servers that you add yourself, and servers that come from plugins. The version requirement has two levels. MCP skills in general need Claude Code v2.1.331 or later, while skills from claude.ai connectors need v2.1.347 or later. Someone on a version between those two meets the requirement for a server they added but not for a connector. Desktop app users should check the Claude Code version of the Code tab.

## The server side

A developer who wants a server to offer skills implements the Skills extension. It is an extension to MCP that specifies how servers list their skills and how they deliver them.

## The user side

Typing `/` at the prompt shows MCP skills in the terminal, in VS Code, and in the Desktop app's Code tab. The `/skills` command is a second way to find them, available in the terminal and VS Code. After finding a skill, you can ask Claude to use it or type its name as a command.

## A date for organizations

For Team and Enterprise plans, January 21, 2027 is the day MCP skills turn on by default.

## Review questions

1. *What minimum Claude Code version runs a skill from a claude.ai connector?* It needs v2.1.347.
2. *Where does `/skills` list MCP skills?* It works in the terminal and VS Code.
3. *What does a server implement to serve skills?* It implements the Skills extension to MCP.